To record what a hillclimb round changed and why, name the target as `"system_prompt"`, `"skill"`, `"tools"` or `"code"`, and write the reasoning in markdown, which the report places above the diffs. These go in `target` and `change_rationale` on a hillclimb/v2 `Variant`. Like `label` and `description`, both can be omitted; `id` cannot.

```json
{
  "id": "v1",
  "target": "system_prompt",
  "change_rationale": "Shortened the formatting rules."
}
```